**My logs show Claude's browser on a site that `urlPolicy` would have refused, and the policy was never invoked for it. Is that a bug?**

That's a known limitation of the beta browser toolset in the Claude TypeScript and Python SDKs. The SDK consults `urlPolicy` (Python: `url_policy`) only for `navigate` calls. If the page opened some other way, for example because Claude clicked a link or a site redirected, the policy never saw it. Requests that a page makes on its own are invisible to the policy as well.

To cover those paths, intercept requests in your driver, the code you supply that operates the browser. The URL policy alone can't bound where the browser goes.